Reasoning about a product at every level, from broad strategy to fine-grained execution, and doing so in each conversation, is the goal that the Craft.io listing in the Claude marketplace sets for Claude. To get there, the listing says, Claude receives product context that is both persistent and structured, covering work items, customer feedback and strategic objectives and key results (OKRs). The product management platform providing that context is Craft.io.